**`employee-handbook`**

`employee-handbook` is a skill in Anthropic's HR Plugin that answers questions about company policies, benefits and procedures. As a skill, it needs no slash command. The plugin's README shows a user simply asking in natural language:

```
What's our parental leave policy?
```

A question like this triggers the skill automatically, and it searches the connected knowledge base for the answer.